**Turning on web access in a Claude API request**

*What exactly goes in the request so Claude can search the web and read pages?*

Declare two entries in the request's `tools` array, one for web search and one for web fetch:

```json
{
  "tools": [
    { "type": "web_search_20260318", "name": "web_search" },
    { "type": "web_fetch_20260318", "name": "web_fetch" }
  ]
}
```

The `type` identifies the dated version of each tool, and the names are `web_search` and `web_fetch`. Web search lets Claude search the web, while web fetch retrieves page content. Both run server-side, so once these definitions are in place Claude takes care of queries, fetching and result processing without any execution in your application.